**`CLAUDE_BASH_MAINTAIN_PROJECT_WORKING_DIR` in Claude Code**

`CLAUDE_BASH_MAINTAIN_PROJECT_WORKING_DIR` is a Claude Code environment variable that freezes the working directory for bash commands. It was introduced in Claude Code 1.0.18, released on June 9, 2025. A second change in that version concerned input: Claude Code added streaming input support that did not require the `-p` (print mode) flag.